**Freeing a Claude Code plugin folder so an install can finish**

Editors, terminals, and other Claude Code sessions can keep a plugin's folder under `~/.claude/plugins/cache` in use while you install. Close them, then retry. Permissions are a separate case: when Claude Code's error asks you to check the plugin cache folder's permissions, regain write access to the folder it names and clear some disk space before trying once more. Both steps resolve the error `Could not move the new copy of this plugin version into <path>`.